**We give Claude Fable 5.2 a very generous token allowance in the prompt so it never feels squeezed. Why are coding runs so expensive?**

The allowance may be contributing. When a harness shows Claude Fable 5.2 a token budget for the task and how much remains, the size of that budget changes how much the model spends. In Anthropic's coding tests at `high` and `xhigh` effort, removing a large budget lowered cost with equivalent performance. Run your tasks without the budget text and compare. This result covers only budget text written into the prompt. The Claude API's task budgets feature, which is in beta, wasn't part of that testing.